Protection against cross-site request forgery (CSRF) in Zoom's user authorization step comes from a random string passed as `state`. Three other query parameters accompany it: the OAuth app's client ID in `client_id`, a `redirect_uri` that has to match the registered URI, and `response_type`, whose value is `code` every time.

```
https://zoom.us/oauth/authorize?response_type=code&client_id={clientId}&redirect_uri={redirectUri}&state={state}
```

The Authentication Guide in the Zoom plugin for Claude presents this address as the authorization URL for User OAuth 2.0.